**I added a prefill and the thinking vanished**

*Odd one. Extended thinking worked fine until I began ending my Claude API requests with a few words of the assistant's reply to steer the format. Now there's no thinking block, and no error either. What happened?*

Those few words are a prefill, and they explain it. With extended thinking, when the assistant turn in progress doesn't open with a thinking block, the Claude API serves the request with thinking off. It doesn't return an error, so the missing block is your sign.

A request that ends with a prefill is one trigger. The other is code that drops the thinking block during a tool loop. The remedy is to send the assistant turn back whole, with its thinking block first.